`--bedrock-region`, the Anthropic CLI (`ant`) flag that sends requests to Amazon Bedrock in a given region, ranked below several other settings when it shipped in version 2.15.0 on 2026-12-01. Precedence went to `ANTHROPIC_API_KEY`, an auth token, a profile named with `--profile`, federation, and Google Cloud, AWS and Foundry settings. The one in use was reported by this command:

```sh
ant auth status
```